**I've built plenty of traditional ML pipelines. How should I lay out a classification project when Claude does the labeling?**

The Claude Cookbook guide "Classification with Claude" (published May 19, 2024) organizes the work into four steps:

1. **Data preparation.** Get training data ready for building the classifier, and test data for assessing its performance.
2. **Prompt engineering.** Design a prompt template that defines the structure and format of each classification prompt.
3. **Implementing retrieval-augmented generation (RAG).** Store embeddings of the training data in a vector database, and retrieve the most relevant examples for each query as added context.
4. **Testing and evaluation.** Classify every test query and compare the predicted categories with the expected ones.

The guide applies these steps to insurance support tickets in Python, with `claude-haiku-5-5` as the model.